**Am I right that vendor-check would call it out if we have an MSA with a vendor that handles personal data but no DPA?**

Yes, and that is the very example the skill gives. The gap analysis in the vendor-check skill of Anthropic's Legal Productivity Plugin tells Claude to flag gaps that may need filling based on the relationship type, such as an MSA without a DPA when the vendor handles personal data. Its coverage checklist has six items, and missing ones are marked "Not found":

```
[CHECK] NDA -- [status]
[CHECK/MISSING] MSA -- [status or "Not found"]
[CHECK/MISSING] DPA -- [status or "Not found"]
[CHECK/MISSING] SOW(s) -- [status or "Not found"]
[CHECK/MISSING] SLA -- [status or "Not found"]
[CHECK/MISSING] Insurance Certificate -- [status or "Not found"]
```